**`{"type": "between_tools"}`**

`{"type": "between_tools"}` is a `thinking` setting in the Claude Messages API under which Claude does no up-front thinking and progress updates come back with text. Claude Sonnet 5.5, which rejects the `"disabled"` type, is the one model that accepts it. Any other model returns a 400 error. The object holds no fields besides `type`, and the request's effort must be `low`, `medium` or `high`, since `xhigh` and `max` lead to a 400 error.

```json
"thinking": {"type": "between_tools"},
"output_config": {"effort": "high"}
```